**What happens to the GPL's "no warranty" language in a country whose law won't enforce it as written?**

Section 17 of the GNU General Public License v3.0 (GPLv3) addresses this case. It concerns the disclaimer of warranty in section 15 and the limitation of liability in section 16. If those two cannot be given local legal effect according to their terms, reviewing courts shall apply the local law that most closely approximates an absolute waiver of all civil liability in connection with the program. One exception is stated: the rule does not hold if a warranty or assumption of liability accompanies a copy of the program in return for a fee. The clause is part of the GPLv3 text in THIRD_PARTY_NOTICES.md of the anthropics/skills repository, included there for FFmpeg 7.0.2.